`group_by[]=rbac_group_id` splits skill usage by RBAC group on the Claude API's beta Get Skill Usage endpoint, `GET /v1/organizations/analytics/skills` (Claude Enterprise plan, `read:analytics` scope). It attributes a user to every group they held at any point during each covered UTC day. The grouped rows are therefore not an exclusive partition of the organization, and their sum can be higher than the org-level totals.

```http
GET /v1/organizations/analytics/skills?date=2026-03-02&group_by[]=rbac_group_id
```